A test run that lasts more than 5 minutes outlives the prompt cache's default lifetime, so the cache can expire before the command ends. Agents built on Claude Opus 5.6 may meet this situation, since the model can lean toward lengthy commands and tests. For workloads whose commands exceed that default, the fitting setting on Claude Platform is the 1-hour cache duration.